# Worked example: tracking monthly API credits for a solo developer and a small team

Claude's Max, Ultra, and Team plans grant monthly credits for the Claude Platform, paid into a linked Claude Console organization. Two cases show how the amounts move.

**Case 1: Dana, a solo subscriber.** Dana is on Max and receives $100 each billing cycle. Partway through a cycle she upgrades to Ultra. A prorated credit lands immediately, and from the next cycle onward she gets $200 each time. Months later she cancels. No further credits are issued, but the balance she already holds can be spent until its expiry. The result would be identical if she had taken a refund or downgraded to an ineligible plan.

**Case 2: a five-seat Team plan.** One Owner links a Console organization and claims on behalf of the entire team. Standard seats contribute $20 and Premium seats $100:

| Seats at deposit time | Calculation | Monthly pool |
| --- | --- | --- |
| 3 Standard, 2 Premium | 3 × $20 + 2 × $100 | $260 |
| 3 Standard, 3 Premium | 3 × $20 + 3 × $100 | $360 |
| 3 Standard, 5 Premium | 3 × $20 + 5 × $100 = $560 | $500 (cap) |

The seats are counted whenever credits are deposited, so the team that adds a third Premium seat sees $360 in the next cycle. In the last row the sum passes the ceiling, and the pooled credit stops at $500 a month.